**Session thread agent of `type: "advisor"`**

`BetaManagedAgentsAdvisor` is one of three shapes that the `agent` field of a Managed Agents session thread can take in the Claude API's beta sessions endpoints. It has `type: "advisor"` and represents a platform advisor roster entry, which is a model that the session's primary thread may consult mid-turn. Besides `type`, the object has a single field, `model`, a string containing the advisor model id.